**The image-size label and coordinate sentence in the Claude Cookbook zoom-tool prompt**

The zoom-tool prompt in the Claude Cookbook (Python) states two things so that Claude knows which pixel space it is working in. First, a text block before each image gives its index and dimensions, such as `Image 0 (1325x777 pixels):`. Second, the question text states the coordinate convention with the sentence "Coordinates are absolute pixels with the origin at the top-left corner."

```python
for i, view in enumerate(views):
    content.append({"type": "text", "text": f"Image {i} ({view.width}x{view.height} pixels):"})
```

In this code, `views` holds the pre-resized copies that Claude sees, and each image block is appended right after its label.